**How does risk detection decide which sessions to review?**

*New here, sorry if this is basic. With self-hosted Claude Managed Agents, I can't tell whether risk detection scans history once, scans continuously, or something in between.*

It works in two stages. The first check reaches back and reviews sessions from the last 28 days. From then on, a check runs daily and reviews only the sessions that are new or have changed since the last check.

So the 28-day lookback belongs to the first check, and the daily checks pick up from the previous one. Each review is a call to Claude Haiku 5.5 billed by your server's inference provider, and checks stop at a daily spend limit of $2,000 USD at list prices.